The address mcp.bolta.ai is where the connector named Bolta connects. That connector ships together with three named components: one for running social media in Bolta (bolta), one for advising on what is waiting for the user's yes (clearing-house), and one for sorting comments and mentions (community-triage). All four come in a single Claude marketplace plugin, which is listed as Bolta for Social Media.